**Q: I keep seeing two similar strings for Claude Platform on AWS, one starting with `com.amazonaws` and one ending in `api.aws`. Are they interchangeable?**

They are different strings with different jobs. `com.amazonaws.{region}.aws-external-anthropic` is the endpoint service name, used when you create an interface VPC endpoint for AWS PrivateLink. `aws-external-anthropic.{region}.api.aws` is the hostname in the base URL that your requests go to.

The hostname is also the service's private DNS name. When private DNS is enabled on the interface endpoint, that hostname resolves to the endpoint from inside your VPC. As a result, the SDK client and your cURL commands keep the base URL they already use.